**Declaring a score where lower is better**

Some eval scores for a Claude-powered app, verbosity for instance, improve as they fall. In the hill-climbing loop (`/claude-api hillclimb`: change the app, rerun the eval, compare), such a score is described as `{"id": "verbosity", "kind": "float", "better": "lower"}`. Other kinds include `binary` and `judge`, and an entry can carry a `label` too. With no declarations at all, the report takes every grade key found across the rows of `results.jsonl` as a metric. To override that inference, put the entries in the `metrics` list of the loop's state file, `_state.json`.